**Precision and MRR under reranking**

Precision and MRR (Mean Reciprocal Rank) are two retrieval metrics discussed for reranking in the Claude Cookbook's "Retrieval augmented generation" guide (July 2, 2024). The guide attributed the precision gain to the re-ranker reducing the number of documents shown to the LLM, the language model that writes the answer. For MRR it was more tentative, saying the metric was likely improved by asking Claude to rank each document's relevance in order. Both observations came from a run with Claude 3 Haiku generating and Claude 3.5 Sonnet judging.